Tokens from a university's sign-on system last fifteen minutes, and the script that fetches them typically takes about ten seconds. Marcus, the administrator, wants the app to know that lifetime and fetch a new token in good time.

Two keys on a `managedMcpServers` entry in Claude Desktop on 3P control the timing of the headers helper, the executable that prints request headers for a managed MCP server. `headersHelperTtlSec` states how many seconds the returned headers stay valid, and it defaults to 300. `headersHelperRefreshBufferSec` states how many seconds before expiry the helper runs again, and it defaults to 60.

```json
"headersHelper": "/opt/corp/bin/corp-sso-token",
"headersHelperTtlSec": 900,
"headersHelperRefreshBufferSec": 60
```

Marcus sets the lifetime to 900 seconds to match his tokens. The buffer should be larger than the helper's typical runtime, so 60 seconds covers his script. A script that usually ran longer than the buffer would call for a higher value.